After a hiring wave, several teams at Noor's company lost the special Anthropic access they had been using. Nobody had touched the workspaces, and Noor, an organization Admin, could not see what had changed besides the headcount.

Headcount may be the cause. Some programs in the Claude Console have a seat cap, a limit on the number of members counted toward the grant, which is the program access Anthropic issued to the organization. When a grant is over its seat limit, the workspaces assigned to it lose access, and they stay without access until the organization is back under the limit. Noor fixes this by reducing the number of members counted toward the grant and then checking again. Not every program has a cap, so this explanation holds only for those that do.